A university's identity administrator compares the Claude Enterprise member list with the staff directory twice a year. She is looking for accounts nobody owns and group memberships added by hand, and she has no need to see anyone's chats.

Torch Security brings Claude Enterprise under identity governance in just this way. Through the Claude Compliance API it reads the Claude org directory and the activity feed, which records logins, admin actions, and configuration changes. It correlates every account to a real identity and runs access reviews that flag out-of-band group grants (those not made through SCIM), orphaned accounts, and dormant access. The integration is read-only and never touches conversation content.

Her Primary Owner must first enable the Compliance API in Organization settings > API. With an access key created under Keys, she follows the Torch Security setup guide.